**Comparison: Analytics Chat and the Analytics API in Claude Enterprise cost management**

Anthropic's webinar "Scaling Claude with Cost Controls" names two analytics tools for managing costs in Claude Enterprise, and it gives each a different job. Analytics Chat answers questions about costs in natural language, which Anthropic also calls "plain-English cost answers." The Analytics API provides usage and cost reporting.

| | Analytics Chat | Analytics API |
|---|---|---|
| What it provides | Natural language answers about costs | Usage and cost reporting |
| Part of the same-day setup | Yes | Yes |
| Named in the 15-minute setup | Yes | No |

The last two rows refer to two lists that Anthropic gives for the webinar.

The first list describes a lightweight setup that one admin can turn on the same day, with the aim of making consumption-pricing spend predictable. Both tools appear in it, alongside model defaults and per-teammate spend visibility, for four items in total.

The second list carries the heading "Set up in 15 minutes." According to Anthropic, an admin can configure three things in that time: model defaults and entitlements, per-teammate spend visibility, and cost answers from Analytics Chat. Entitlements are named in this list only, paired with model defaults. The Analytics API is not among the three items, so the 15-minute figure as stated does not cover its usage and cost reporting.